**Can my MCP server cache introspection results, and for how long?**

A Model Context Protocol (MCP) server can cache tokens or the results of token introspection, which is the call that asks the authorization server about an opaque token. Two rules apply if you do. First, encrypt the tokens that you store. Second, delete each cache entry by the time its token expires.

The token's expiry is therefore the upper limit on an entry's life. The introspection response gives that time in its `exp` field, and your server should already be rejecting any token whose response lacks `exp`, so every token that you accept comes with a deadline for removing its entry.